Two tool calls in Claude Managed Agents can both end in `"ask"` for different reasons: one tool has the `always_ask` policy, while the other was evaluated by the server under `auto`. Telling them apart takes the name of the policy, and under `auto` the server's own determination, which comes with a `reason_code` when the outcome is `ask` or `deny`. Most tool-use events supply all of this in the `evaluation` object: `type` for the policy, and a nested `evaluated_permission` object for the determination under `auto`.